# How to write a conclusion that meets the cookbook-audit rubric

These steps apply to notebooks in Anthropic's claude-cookbooks repository, following the cookbook-audit skill that Claude uses to review them. That skill rates the Conclusion as "Recommended," in contrast to the Introduction, Prerequisites & Setup, and Main Content, which it rates "Required." It nonetheless lists four elements that the conclusion must include.

1. **Recap.** Reread the learning objectives stated at the start of the notebook and map back to them. Failing to do so is one of three conclusion anti-patterns, the faults that the skill tells Claude to flag.
2. **Say what was accomplished.** Summarize the key points. Stopping here is a second anti-pattern, because simply restating what the notebook did gives the reader no guidance.
3. **Give application guidance.** Explain how users can apply the lessons to their specific context, which is the alternative the skill prefers to all three faults.
4. **Offer next steps.** Name related resources or ideas to pursue.

Then check the wording. The third anti-pattern is the generic summary, and the skill's example of one is "We've demonstrated how the SDK enables..." Its model for actionable guidance reads "Consider applying this to X... Next, try Y...".

Some related material has an optional heading of its own in the same rubric. Variations holds alternative approaches or extensions, Performance Notes holds optimization considerations, and Further Reading links to relevant docs, papers or deeper explanations.